Windsor.ai for Shopping Feeds is a plugin listed in the Claude marketplace. It is meant for finding and fixing problems in product feeds and in Shopping ads, with the work done from Claude through Windsor.ai. A product feed here is product data of the kind held in Google Merchant Center, and the plugin's listing offers an "Add to Claude" button for installing it.